# Getting to an object on a slide or a layer in an artboard

From outside, a slide in Claude Slides counts as one Tab stop, and so does an artboard's title in Claude Design. Reaching what's inside means going a level deeper, which is the job of Return (Enter on Windows). The same key enters a group or starts editing a text box. Once inside, step among items at that level with Tab and Shift+Tab. Tab keeps you on the slide, so Escape is what takes you back out.